Error handling is the last open task for a transcript lookup widget at an architecture studio. The widget currently shows "server problem" whenever a request for a desktop conversation returns 404, and the developer wants a more accurate message.

One cause to account for is zero data retention (ZDR). In the Compliance API, available to Claude Enterprise organizations, a local session is a conversation that ran on a user's machine. When ZDR is in effect for a local session, the retrieve endpoint and the messages endpoint both answer 404. The session is also excluded from the results of `/v1/compliance/apps/sessions/local`, so scanning the list for it finds nothing.

The widget's message can therefore name ZDR as a possible reason that the transcript is unavailable.